Not every tool that an agent holds has to be given the same permission treatment. Claude Managed Agents offers per-tool configuration for this, and it includes policies on custom tools. The mechanism is the permission policy, and a policy has one of three types: `auto`, which comes with three outcomes, `always_ask`, or `always_allow`.